**Q: Someone told me a Figma engineer said earlier AI models just weren't smart enough to design well. Is that what they said?**

Not quite. The complaint was about taste, not intelligence. An engineer for Figma Make, Figma's Claude-powered prototyping product, said in Anthropic's case study that before Anthropic came around, AI models "were intelligent, but they definitely lacked taste, they lacked character." In the engineer's account, asking those models to generate a design produced something "rather flat." The engineer then described the change: "And then Anthropic came around and now we have both intelligent models and models with taste."